# Troubleshooting Claude Tag: Claude can't read, reach or post somewhere

These entries cover access problems with Claude Tag, which is Claude in Slack.

**Claude says it can't reach a tool or service from a channel.**
The likely cause is that the channel was never granted that access. In a channel, Claude works with the channel's connections, meaning the tools an admin linked for it, such as GitHub or Drive.

**Claude says it can't read a public channel, or it only returns what search finds.**
Reading a public channel's full history requires Claude to be a member of it. Open that channel and run:

```text
/invite @Claude
```

**Claude was invited to a private channel but can't discuss it elsewhere.**
This is expected. The invitation lets Claude work inside the private channel, and the messages stay readable only from there. No other channel and no DM can surface them. Move the question into the private channel.

**Claude won't post into another channel.**
Check which workspace the target belongs to. Claude can't post into a channel in a different workspace. Posting into other public channels is possible, but the rules depend on where you make the request, so the place you asked from matters.

**Claude doesn't answer in a channel shared with another company.**
A channel of that kind is a Slack Connect channel. Claude responds there only after an Owner or a Claude Tag admin turns it on for that channel. Even once it is on, Claude works there with limited access.